**The update that dropped a tool and missed production**

Two surprises followed a small change at a podcast hosting company. The developer sent an update containing only the modified built-in toolset for the show-notes agent, and its custom tool vanished. Meanwhile the production deployment behaved exactly as before.

Both follow from how agent updates work in Claude Managed Agents (beta). An update replaces the entire `tools` array (`Tools` in C# and Go), so each entry worth keeping has to be included again. It also reaches new sessions only, and pinned versions stay put:

- A deployment pins one agent version and has to be pointed at the new version.
- Another agent that names this one in the `predefined_agents` list of its `subagents` or `workflows` holds on to the version it pinned, so it needs its own update.

Sessions already in existence are tightened separately, by updating their tools.